Uploading is not the only way to supply skills to an agent in Claude Managed Agents. Consider a developer whose project already lives on GitHub and who wants the agent's skills to come straight from that code. When a session (a single run of the agent) begins, skills placed in the top-level folder of the repository are discovered. That folder is `.claude/skills`, located at the repository root, and the feature is skills from a GitHub repository.